# Code with Claude and Code with Claude: Extended compared

Anthropic used two similar names for two related events: Code with Claude, and Code with Claude: Extended, whose Tokyo edition was scheduled for 11 June 2026. They differed in purpose and in audience.

| | Code with Claude | Code with Claude: Extended Tokyo |
|---|---|---|
| Anthropic's one-line description | "where you hear what's new" | "where you see it in the wild" |
| Intended audience | Software developers, engineers and technical leaders who are building with AI | Independent developers and early-stage founders |

**Audience.** Code with Claude is designed for a wide range of experience. Anthropic says that it has sessions tailored to people who are just getting started with Claude and to experienced builders alike. Extended Tokyo had a narrower audience, since Anthropic described it as being "just for" independent developers and founders at an early stage.

**Purpose.** In Anthropic's contrast, Code with Claude is the place to hear what is new, and Extended is the place to see it "in the wild." The content announced for the Tokyo Extended day consisted of stories from founders, deep-dives from builders, and workshops from Anthropic's Applied AI team that were described as "laptops-open."

**How the two are related.** Extended Tokyo grew out of Code with Claude. Anthropic explained that in-person demand for Code with Claude had far exceeded what it expected, and that it added a second day in order to give more people access to the event experience.